Someone at a coffee-roasting subscription company built a small internal admin page with buttons for managing Claude Platform resources. Each new resource type means another form, and the page keeps no history of edits.

The Anthropic CLI, named `ant`, removes the need for more forms: it exposes every API resource on Claude Platform as a subcommand, so those resources can be handled from a terminal.

The missing history is addressed by one command in particular:

```bash
ant apply
```

`ant apply` is the recommended way to keep resources such as agents and environments as version-controlled files. With the definitions stored in the team's repository, edits are tracked like edits to application code. Skills, memory stores, vaults and deployments can be kept as files in the same way.